**Python calls to skip during a migration audit**

Searching a Python codebase for `output_format` before leaving the structured outputs beta can turn up calls that are already correct. A call can stay as written when the value is a Pydantic class, such as `output_format=ContactInfo`, and the method is the Anthropic Python SDK's `parse()` or `stream()`. In that case the SDK delivers the model to the Claude API as `output_config`, so no beta header is involved. A schema dictionary is a different case and raises a `TypeError` in v1.0 and later.